**`input_file` as a metadata entry in a Python call**

`input_file` is the key that this Python SDK example uses inside `metadata` to name a file for a self-hosted Claude Managed Agents (beta) session. Here `client` is the SDK client, and `agent` and `environment` already exist:

```python
session = client.beta.sessions.create(
    agent=agent.id,
    environment_id=environment.id,
    metadata={"input_file": "s3://my-bucket/data.csv"},
)
```

The call saves the S3 location on the session at the moment the session is created. It does not place `data.csv` in the sandbox, since Anthropic mounts no files there. The spawn script or `--on-work` handler reads the reference and stages the file.